**The `/plugin` Errors tab and non-overlapping dependency ranges**

The **Errors** tab of `/plugin` in Claude Code shows an entry when installed plugins set version ranges on a shared dependency and those ranges don't overlap. The entry names the constraining plugin, which is the plugin that declares a range on the dependency. In this situation auto-update does not move the dependency to another release. The dependency stays at the version that is currently installed.